**Q: My understanding is that job-post-builder's "About the Role" part describes the outcome after a year rather than listing duties. Correct?**

Yes. In the Job Post Structure Guide, the reference file used by the job-post-builder skill in Anthropic's Small Business plugin, About the Role is a single paragraph describing what success in the role looks like 12 months in. The question it answers is what this person will have built, shipped or changed by then. The duties come afterward, in the bulleted What You'll Do section, and the guide's reasoning is that the 12-month picture of success grounds those responsibilities.